Marking a release as breaking is reserved for maintainers, who do it with a `!` or with this footer:

```
BREAKING CHANGE:
```

A breaking release is a major version, or a minor one below 1.0. The markers go with the Conventional Commits format, which commit subjects and PR titles follow, with forms such as `feat(scope):`, `fix(scope):`, `chore` and `docs`. The rule appears in the `CLAUDE.md` of the anthropic-sdk-rust repository.